Compliance API integration design on Claude Platform covers three questions that the endpoints leave open. How will the system consume the Activity Feed, which returns an organization's `Activity` records? How will its output be correlated with a security information and event management (SIEM) system? Where will long-term copies of activity and content be kept? A production integration has to answer each question, and all three are independent of the endpoints themselves.